**What Validate External Key does when it is called**

Validate External Key, the Claude API endpoint at `POST /v1/organizations/external_keys/{external_key_id}/validate`, triggers a live test of the customer's KMS (key management service) key. Anthropic performs an encrypt/decrypt roundtrip against the KMS key configured for that External Key, then waits up to 30 seconds for the result. A roundtrip that times out is reported with the status `failure`.